**My message history alternates strictly, but I skipped saving one assistant turn. Do I start a fresh `user` message for the build result?**

No. With async tools on the Claude Messages API, your application answers a slow call with a `status: "running"` result and sends the real result later. Sometimes you leave one of Claude's responses out of `messages`, for example because it was empty or because `max_tokens` cut it off in the middle of a tool call. In that case, the `user` message that you sent last is still the end of the conversation, and the build's new `tool_result` goes into that same message. Check first whether the message already has a block for the build call, because a message can contain only one result for each call.